A sports nutrition coach has placed one of her best meal plans in a Claude prompt as a model answer. She worries that the plan alone doesn't reveal what she values in it: the exact quantities, the clear layout and the respect for the athlete's restrictions.

Her plan is an example in the sense of one-shot prompting, a sample input/output pair that guides Claude's responses. Such examples become more effective with a brief explanation of why they are good, placed after the closing `</ideal_output>` tag:

```
<ideal_output>
[Your example output here]
</ideal_output>

This example meal plan is well-structured, provides detailed information on food choices and quantities, and aligns with the athlete's goals and restrictions.
```

The added sentence helps Claude understand not just what to produce, but why that output is considered ideal.